Tool search is a Claude API feature for agents that have many tools available but need only a few of them on any given request. With it, Claude searches the tool set and loads just the schemas that are relevant to the work at hand. A schema here is the definition that tells Claude a tool's name and arguments. The developer therefore does not have to place every definition in the context window upfront.